A QA engineer worries that an enormous build log will flood his Claude Code session, while he pays no attention to a test run that prints a few hundred tidy lines. His concern is pointed at the wrong output.

Really big outputs are fine. After 30,000 characters, Claude Code writes a command's output to a file and puts only a short preview and the path in the conversation. The limit can be changed with `BASH_MAX_OUTPUT_LENGTH`.

Lydia Hallie's article "Maximizing the value of your Claude Code sessions" says the problem is everything under that limit. Such output is appended to the conversation just like a file Claude read, and it is sent again on later turns. A test runner that prints 400 passing tests one line at a time comes in under the limit, and those 400 lines become part of every remaining turn.